Priya is the only IT staff member at a small K-8 school. She is partway through setting up Claude for her teachers, the domain verification step has her stuck, and she has been searching forums for someone who hit the same snag. Her school has never dealt with anyone at Anthropic directly.

For questions about setting up Claude for Teachers for a US K-12 school or district, administrators should contact Claude Support. The Help Center article "How to get support" is at https://support.claude.com/en/articles/9015913-how-to-get-support. Support is the route for her setup question, and it also handles problems with the initial application, for which only one can be open per email domain at a time. Districts that work with an Anthropic account team have an additional contact for procurement paperwork, security reviews, or multi-organization setups, but Priya's school has no such team, so Support is where she goes.